**Q: We're deciding whether the claude-for-legal chronology output would fit how our team works. How is the working document laid out below the header?**

The working chronology template in the litigation-legal plugin's chronology skill, from Anthropic's claude-for-legal repository, has five parts. First comes a Timeline table:

```markdown
| Date | Event | Tag | 🔒 | Sources |
|---|---|---|---|---|
| [YYYY-MM-DD] | [what happened, one sentence] | 🔴/🟡/⚪ | [blank / 🔒-flag / 🔒-review] | [file paths or Bates] |
```

Sources are given as file paths or Bates numbers, and 🔒 marks privilege flags. Next, Key events pulls out only the 🔴 (Key) entries, each with a "Theory tie" line on why it matters. Gaps, a marker-discipline legend and a version record follow.